**After I write a plugin installation setting, I want to save the setting's ID in our database so we can refer to it later. Where is that ID in the response?**

There isn't one. Set Plugin Installation Setting (`POST /v1/organizations/plugins/{plugin_id}/installation_settings/{target}`), part of the Claude Plugins API for Claude Enterprise organizations, returns a `BetaPluginInstallationSetting` object. That object represents the installation setting an organization-owned Plugin holds for a single target, and it has no ID of its own. It is addressed by two values together: the Plugin's ID (prefixed `plugin_`) and the target, which is `organization` or an RBAC Group ID prefixed `rbac_group_`. Store that pair as your key.